Quote extraction is a prompt pattern for long document tasks on current Claude models, including Claude 4.6 and later models and Claude Haiku 4.5. The prompt asks Claude to quote the relevant parts of the documents before doing the task, which helps it focus on that content and ignore the rest. One version, placed after the documents, reads:

```text
Find quotes from the patient records and appointment history that are relevant to diagnosing the patient's reported symptoms. Place these in <quotes> tags. Then, based on these quotes, list all information that would help the doctor diagnose the patient's symptoms. Place your diagnostic information in <info> tags.
```